Scores, chat logs and stack traces for a Claude-powered choir rehearsal scheduler share a single spreadsheet, and nobody can tell which zeros were wrong answers and which were crashes.

The `/claude-api build-eval` layout splits each run's output by whether an attempt could be scored:

| File | Contents |
|---|---|
| `results.jsonl` | one JSON object per case, including its `grade` |
| `traces/<id>_rep<k>.json` | the full conversation for that case |
| `errors.jsonl` | one line per attempt that failed before producing a scorable output |

By default the runner writes into `.claude/hillclimb/<flow>/baseline/`. Failed attempts stay out of `results.jsonl`, where they would be scored as model failures and skipped on resume. They remain visible, because the report shows the error count for each variant (a version of the app under test) next to its case count.